`GET /v1/compliance/organizations/{org_uuid}/settings` reads the effective (enforced) settings of one linked organization through Anthropic's Compliance API. Replace `{org_uuid}` with the organization's UUID, put a Compliance Access Key in the `x-api-key` header, and send `anthropic-version: 2026-10-21`. With cURL:

```bash
curl --fail-with-body -sS \
  "https://api.anthropic.com/v1/compliance/organizations/{org_uuid}/settings" \
  -H "x-api-key: $ANTHROPIC_COMPLIANCE_ACCESS_KEY" \
  -H "anthropic-version: 2026-10-21"
```

The key needs the `read:compliance_org_data` scope, and an Admin API key (`sk-ant-admin01-...`) is rejected with 403 Forbidden.